The team behind a pharmacology study app picks a favorite model as the backup for refused questions. The Claude API rejects the request with a 400 `invalid_request_error` of this form:

```text
'{entry}' is not a valid fallback target for '{model}'. See this model's `allowed_fallback_models` on GET /v1/models/{model}.
```

Server-side fallback, the beta (header `server-side-fallback-2026-07-01`) that retries refused requests on another model, accepts only permitted fallback models in `fallbacks`. An entry fails if it names a model outside the requested model's list, the requested model itself, or a model that the team can't access.

To fix it, the developer calls GET /v1/models/{model} with the beta, reads `allowed_fallback_models`, and names one of those models in the entry.